**If a thief can grab requests with a stolen connect token, doesn't that mean they saw the contents of our MCP tool calls?**

Taking a request and reading it are different things on a Claude Enterprise MCP tunnel. A revoked connect token's open connections end within about 5 minutes (within 1 hour during an outage of Anthropic's token check). In that window the holder can take your requests, which can fail, but can't read them with only the token.

The condition "only the token" matters. If a setup token was exposed along with the connect token, or if anything else could be exposed, such as stored keys, a host or an Owner's account, check whether the procedure for a compromised MCP tunnel applies.